A furniture retailer's shopping assistant stayed healthy for most of an hour after an engineer disabled an encryption key, and then every call to Claude failed. The delay is expected on Claude Platform when a workspace uses a customer-managed key (CMEK), a key held in your own key management service that Anthropic uses to encrypt your data. The key here came through Enterprise Frontier Safeguards, which is in beta.

Two events take the key away from a workspace: someone revokes or disables it, or the key management service can't be reached. In either case requests may go on succeeding for up to an hour before requests to the workspace fail. For a revoked or disabled key, this applies if the key has taken effect.

The remedy depends on the cause. Re-enable the key or restore Anthropic's access to it, or else restore access to the key management service.